**`Stream` screen share functions**

`Stream`, obtained from the `VideoClient` singleton with `getMediaStream()`, holds the screen share functions of the Zoom Video SDK for Web. The Zoom plugin's "Singleton Hierarchy: Navigation Guide" lists calls for sending a share, viewing one, reading share state and setting share permissions. Both `attachShareView` and `detachShareView` return a `VideoPlayer`.

```
startShareScreen(canvas, options?), stopShareScreen()
pauseShareScreen(), resumeShareScreen()
startShareView(canvas, userId), stopShareView()
attachShareView(userId, el?)         → VideoPlayer
detachShareView(userId, el?)         → VideoPlayer
isStartShareScreenWithVideoElement() → boolean
getActiveShareUserId()               → number
getShareStatus()                     → ShareStatus
getShareUserList()                   → Participant[]
lockShare(isLocked), setSharePrivilege(privilege)
```